A user who asks for an intrinsic value analysis, a company valuation by Discounted Cash Flow (DCF) methodology, or a detailed financial model with growth projections and terminal value calculations is making the kind of request that one skill in Anthropic's financial-services repository is written for. By default, its inputs come from two places: everything the user has supplied, and whatever MCP (Model Context Protocol) servers are available. That skill is dcf-model, part of the model-builder agent plugin.